**Receiving Claude's output as it is generated**

Incremental delivery of a beta Messages API response works over server-sent events. Developers on the Python, Ruby or TypeScript SDK are advised to use a helper that switches streaming on and gathers the events into the finished message, and that helper is `messages.stream()`. The lower-level route yields a raw event stream from the SDK, and it is selected by setting the body parameter `stream` to `true`.

```json
"messages": [{"role": "user", "content": "Hello, Claude"}],
"stream": true
```